An on-call reliability engineer notices that her team's live Zoom captioning service stops for good whenever its connection drops. She wants it to retry on its own without looping forever.

The Zoom plugin for Claude, in Anthropic's knowledge-work-plugins repository, includes a reconnection example for Zoom RTMS (Realtime Media Streams). Its `RTMSClient` class uses exponential backoff, meaning the wait doubles after each attempt, and its constructor sets `maxReconnectAttempts` to 5.

```javascript
connect() {
  this.ws = new WebSocket(this.config.url);

  this.ws.on('close', () => {
    if (this.reconnectAttempts < this.maxReconnectAttempts) {
      const delay = Math.pow(2, this.reconnectAttempts) * 1000;
      setTimeout(() => this.connect(), delay);
      this.reconnectAttempts++;
    }
  });

  this.ws.on('open', () => {
    this.reconnectAttempts = 0;
    this.authenticate();
  });
}
```

On `close`, the client waits `Math.pow(2, reconnectAttempts) * 1000` milliseconds and reconnects, up to 5 attempts. On `open`, it resets the counter to 0 and authenticates again.